**Curve, lifetime, extensions: what should a tunnel-only CA look like when I generate it myself?**

For a Claude Enterprise MCP tunnel where you supply the certificate authority (CA) and its key, the command below makes an EC key on `secp384r1` with named-curve encoding, signs with SHA-384, and sets a validity of 1825 days. The extensions are critical `basicConstraints` (`CA:TRUE,pathlen:0`), critical `keyUsage` (`keyCertSign,cRLSign`) and `subjectKeyIdentifier=hash`. The common name is `MCP Tunnel CA`. Run it with OpenSSL 3 in a new, empty directory, where it writes `ca.key` and `ca.crt` under `umask 077`:

```bash
(umask 077; openssl req -x509 -newkey ec -pkeyopt ec_paramgen_curve:secp384r1 \
  -pkeyopt ec_param_enc:named_curve -nodes -sha384 -days 1825 -keyout ca.key -out ca.crt \
  -config <(printf '%s\n' '[req]' prompt=no distinguished_name=dn x509_extensions=ca \
    '[dn]' 'CN=MCP Tunnel CA' '[ca]' basicConstraints=critical,CA:TRUE,pathlen:0 \
    keyUsage=critical,keyCertSign,cRLSign subjectKeyIdentifier=hash))
```

Use this CA for that one tunnel.